**`plugin_marketplaces.list` and `plugin_marketplaces.retrieve` in the Python SDK**

`client.organization.plugin_marketplaces.list()` is the Python SDK method for listing plugin marketplaces through the Plugins API, available to Claude Enterprise organizations. Looping over its result requests further pages automatically. Its companion, `client.organization.plugin_marketplaces.retrieve()`, takes a marketplace ID and returns that one marketplace by calling `GET /v1/organizations/plugin_marketplaces/{marketplace_id}`, an endpoint that needs the `read:plugins` scope.

```python
client = anthropic.Anthropic()

marketplaces = client.organization.plugin_marketplaces.list(owner_type="organization")

for marketplace in marketplaces:
    print(f"{marketplace.id}: {marketplace.name}")

marketplace = client.organization.plugin_marketplaces.retrieve(
    "marketplace_01Lp8uM5qS1yG6tV3aW4kQ7r"
)
```